**Has anyone measured `low`, `medium` and `high` effort on Claude Opus 5.5? Curious whether they're far apart.**

Anthropic has, using one prompt that asked for a recommendation in under 200 words and three runs on Claude Opus 5.5. Effort sets how many tokens Claude spends on a response. The ranges were:

| Level | Output tokens | Thinking tokens |
| --- | --- | --- |
| `low` | 468–495 | 14–16 |
| `medium` | 540–569 | 77–97 |
| `high` | 450–578 | 19–116 |

Output totals for these three levels sat fairly close together, all between 450 and 578 tokens. The `high` range was the widest of the three, and its thinking ran both below and above the `medium` range. Your counts will depend on the prompt and the model, so measure with your own requests.